Whatever the signed-in Amplitude account can reach becomes available to all members of each channel where Claude Tag's Amplitude connector is turned on, because any of them can ask Claude to use the connector. An admin who signed in with a personal account would be sharing that account's reach with those channels. The recommended setup is to create a separate Amplitude user just for this purpose, with an address such as `claude@yourcompany.example.com`, and to use that user when choosing the **Sign in to Amplitude as Claude** route.